"A bit slower. No, snappier." A front-end designer has spent ten messages describing a menu animation, and he still has layouts to choose between.

A Claude Code artifact, a live page published to claude.ai on Pro, Max, Ultra, Team, and Enterprise plans, handles both jobs. It can provide sliders, toggles, or input fields bound to whatever he is adjusting, so he explores values directly:

```text
Build an artifact with sliders for the easing curve, duration, and delay so I can try values on this transition. Show the animation live as I move them.
```

It can also show several variants on one page for comparison, which works for layouts, copy, API shapes, or implementation plans:

```text
Make an artifact with four distinctly different layouts for the settings panel. Vary density and grouping, and lay them out as a grid with a one-line tradeoff under each.
```